Which request did an Anthropic reviewer look at? The answer is a `msg_...` identifier that the organization has already received once, in the `id` field of the Claude Messages API response body for that request. The same identifier reappears when Access Transparency writes an `anthropic_access` event, its record of a human view, to the Compliance API Activity Feed. The event field that carries it is `resource_details.id`.